**Usage limits and agent counts in multi-agent runs**

Hitting a usage limit used to mean that Claude Code dropped the affected agents of a workflow. Version 2.1.271 replaced that with a pause, followed by automatic continuation once the limit resets. The same release set small as the default size for Pro plans and reduced the medium size guideline to 10 agents, down from 15. All of these changes apply to the feature called dynamic workflows.